Monitoring connection quality and statistics in the Zoom Video SDK for Web relies on the Network category, which holds the `*-statistic-data-change` events and `network-quality-change`. Watching hardware and its permissions relies on the Device category, where the two names are `device-permission-change` and `device-change`. Both groupings are set out in the quick reference table within the events reference of the Zoom plugin for Claude.

```javascript
client.on('network-quality-change', (payload) => { /* handle */ });
```